**Q: We already back off and retry on 529s from the Claude API, but our nightly job fires everything at once and still loses requests. What else is worth trying?**

A 529 `overloaded_error` reflects high API demand or service capacity being reached. Keep the exponential backoff, and consider three further measures:

1. Use a different model. Haiku is often less loaded.
2. Spread requests over time so that they don't all go out together.
3. Implement request queuing, so that work waits its turn before being sent.

For a job that launches everything in one burst, the second and third fit most directly: put the work in a queue and release it gradually through the night. Switching models is an option for the tasks where another model meets your needs.